Workload identity federation is a way for the Claude Security Plugin's GitHub Action to authenticate without a Claude API key. An organization admin sets it up in the Claude Console under Settings → Workload identity → Connect workload. The issuer is New provider → GitHub Actions, or Registered issuer if that tile reads Registered. The target is New account, a service account that the admin names. The plugin's CI guide recommends creating a standalone workspace for this job alone, with a monthly spend limit, instead of sharing the Default Workspace.